**Mods API calls as events in Claude Code**

`fs.read` is the event that corresponds to a `$.fs.read` call in the Claude Code mods API, the `$` object that a mod's hooks call to act. It is one example of a wider pattern: file calls, process calls, network calls, and most other mods API calls are also events. A mod that sits earlier in the chain of mods can observe those calls, rewrite them, or refuse them.